Rosa runs a small bakery and wants a website for her seasonal menu. She already talks to Claude about recipes and supplier emails, and she has decided to host the site on Netlify. What she lacks is a way to connect the two, so that putting the site online and looking after it can happen through her assistant.

The Netlify plugin covers this need. It is listed in the Claude marketplace at claude.com/marketplace/plugins/netlify, and its stated purpose is to "Create, deploy, manage, and secure websites on Netlify." Those four verbs match Rosa's plans: building the site, publishing it, maintaining it as the menu changes, and keeping it protected.

To get started, she visits that marketplace page and selects the "Add to Claude" option on the listing, which opens in a new tab.